When `terraform destroy` errors on a federation rule under a plain workspace login, the rule may still exist on the Claude API. The beta `anthropics/anthropic` provider leaves it in state, and clearing it with `terraform state rm` would be a mistake. Plan and apply stop the same way, and service accounts are affected too. What the credential is missing is the `org:admin` scope. Once the managing provider block has it, a new plan proposes to create only what has truly disappeared.